**Recipe: a morning briefing agent with local results and short pages**

This recipe builds a Claude Managed Agents agent (beta header `managed-agents-2026-04-01`) that searches for readers in Chicago and keeps fetched pages from crowding its context. It uses the Python SDK.

```python
client = Anthropic()

agent = client.beta.agents.create(
    name="Morning Briefing",
    model="claude-opus-5-6",
    tools=[
        {
            "type": "agent_toolset_20260401",
            "configs": [
                {
                    "name": "web_search",
                    "blocked_domains": ["ads.example.com"],
                    "user_location": {
                        "type": "approximate",
                        "country": "US",
                        "timezone": "America/Chicago",
                    },
                },
                {
                    "name": "web_fetch",
                    "blocked_domains": ["ads.example.com"],
                    "max_content_tokens": 20_000,
                },
            ],
        }
    ],
)
```

**Placing the ingredients.** Apart from `enabled` and `permission_policy`, a web tool entry accepts four settings. Both tools take `allowed_domains` and `blocked_domains`. Only `web_search` takes `user_location`, and only `web_fetch` takes `max_content_tokens`.

**Local results.** `user_location` localizes search and has the same fields as the `user_location` parameter of the Messages API. The API rejects the request if `timezone` is not a valid IANA time zone name, or if `country` is one the search provider does not support. The country error ends in `user_location.country: not a country the search provider supports`.

**Short pages.** `max_content_tokens` caps the amount of fetched page content that is included in the context. Its value has to be a positive integer, which rules out `0`.

**What happens in a session.** The same blocked host shows up differently for each tool. Search results from `ads.example.com` are omitted. A fetch of a URL on that host gives the agent an error result: the `agent.tool_result` event carries `is_error: true`, and its content names the code `url_not_allowed`.